# Questions before running an agentic search benchmark on the Messages API

These answers concern the Python harness in the Claude Cookbook notebook published on June 25, 2026, which tests `claude-sonnet-5-5` on DeepSearchQA-style questions.

**What has to be installed or enabled?**
The harness needs Python 3.11+ and the `anthropic` Python SDK at 0.111.0 or newer. The Anthropic API key needs access to the `web_search`, `web_fetch` and `code_execution` server tools.

**How much does a trial cost?**
The notebook put its three demo questions at a few dollars of API spend and about 5–10 minutes.

**What about a complete benchmark?**
For a full 900-question run, the estimate was a few hundred dollars and a couple of hours at moderate concurrency. The notebook itself did not re-execute that run.

**Which settings decide how hard the model works?**
Four request-level parameters tell the model how much work to put in and how to manage its own context on a long agentic task. They are thinking, effort, the task budget and compaction, which is the server-side summarizing of history once the conversation reaches a trigger threshold. Task budgets and compaction are betas.

**What values does the harness choose?**
Thinking is adaptive, effort is `max`, and the task budget totals 3,000,000 tokens. Effort and the budget sit together in the output config:

```python
THINKING = {"type": "adaptive"}
OUTPUT_CONFIG = {
    "effort": "max",
    "task_budget": {"type": "tokens", "total": 3_000_000},
}
```

**Do those values suit every model?**
To reproduce another model's score, take the effort tier and the compaction trigger from that model's model card.